Mariam runs a protein biochemistry lab and has picked up AI habits the scattered way: a tip from a postdoc, a prompt copied from a colleague, a few afternoons of trial and error. She wants something organized that she can finish in a known amount of time.

AI Fluency for Scientists (beta), a course on Claude Academy, fits that need. It is a structured program that teaches how to approach scientific work in an AI-fluent way. The course has 40 lessons and takes about 3 hours in total, so Mariam can plan for it as one long afternoon or several short sittings. It offers no completion badge, so if she hopes to show her department a credential afterward, this course will not provide one. It is also labeled beta.